**Q: Got error 4705 from Zoom's OAuth. I think it means my grant type is one Zoom doesn't accept. Am I reading that right?**

You are. Per the zoom-oauth skill in the Zoom plugin, Zoom OAuth error 4705 is "Grant type not supported". The grant type identifies which OAuth flow a token request uses, and the skill says to use one of four values:

- `account_credentials`, for the Account (Server-to-Server) flow
- `authorization_code`, for the User flow
- `urn:ietf:params:oauth:grant-type:device_code`, for the Device flow
- `client_credentials`, for the Client (chatbot) flow

Compare the `grant_type` value in your request against these strings. For the Device flow, the value listed is the full URN shown above.